Teams write access in Claude's Microsoft 365 connector is limited to messaging. Claude can send a chat message (`teams_send_chat_message`), post or reply in a channel (`teams_send_channel_message`, `teams_reply_channel_message`), or start a new chat (`teams_create_chat`). It can't modify Teams settings, memberships or permissions. For work or school accounts, an admin has to enable all write tools, the Teams ones included, before they can be used.